**`z.infer` for MCP tool handler parameters**

`z.infer` turns a Zod schema into a TypeScript type. The Node/TypeScript guide in Anthropic's mcp-builder skill, written for v1 of `@modelcontextprotocol/sdk`, applies it to the input schema of its sample search tool to produce `UserSearchInput`, then uses that type for the handler's argument. Because the Zod schema handles input validation, the code inside the handler works with parameters that are already validated.

```typescript
type UserSearchInput = z.infer<typeof UserSearchInputSchema>;

async (params: UserSearchInput) => {
  // Input validation is handled by Zod schema
}
```